Field technicians at a telecom company use Cowork on laptops that drop offline often. A developer checking exported conversations for completeness finds questions followed by empty replies, although technicians say they saw some text before the connection died.

The Compliance API's local session messages endpoint, available to Claude Enterprise organizations for sessions on users' machines, explains these turns. The reply carries `provenance.type` of `content_unavailable` with `provenance.reason` of `client_aborted`. That reason means the client closed the connection or canceled the request before the response completed, so the response was not captured.

Any partial output already streamed to the laptop is not included, and the `content` array is empty. The reason applies only to assistant-role turns, so the completeness check can look for it on messages whose `role` is `assistant` and mark them as interrupted.